**Which headers does Get Compliance Settings take?**

*I've used plenty of Claude API endpoints. For the compliance settings GET, is a beta header mandatory, and what value does it want?*

It isn't mandatory. `GET /v1/organizations/compliance_settings`, found among the beta organization endpoints, accepts two optional headers: `anthropic-version`, a string, and `anthropic-beta`, an array of AnthropicBeta values. Put `efs-2026-10-01` in `anthropic-beta` when you want the endpoint's beta features, which are additional parameters, accepted values and response fields. One such response field is `access_transparency`, returned only when that header is sent and Access Transparency is available to the organization.

```bash
curl https://api.anthropic.com/v1/organizations/compliance_settings \
    -H 'anthropic-version: 2026-10-21' \
    -H 'anthropic-beta: efs-2026-10-01' \
    -H "Authorization: Bearer $ANTHROPIC_API_KEY"
```